An admin deciding whether to approve a particular Skill for an organization is asking something different from whether the platform's Skills mechanism is secure overall. The broad question is answered by the security considerations in the Agent Skills overview, which give platform-level details. The narrow one calls for examining the Skill itself, scoring it against risk indicators and working through inspection steps. Those two tools are the risk tier assessment and the review checklist for enterprise Agent Skills.